Setting up a new config in LaunchDarkly raises a choice between two modes, agent and completion, and involves creating the config, adding variations with models and prompts, and verifying the setup. Claude can help a user through each of those parts with the LaunchDarkly plugin, where the relevant skill is `configs-create`.